Kenji runs developer tooling at a company that mixes short aliases with long provider IDs. While writing custom rows for Claude Code's `/model` menu, he wonders which ID format is allowed and whether renaming a row could send requests to a different model.

In the `modelPicker` setting (Claude Code v2.1.242 or later), each row's `model` value is taken verbatim, so it accepts anything the `--model` flag accepts. That means an alias such as `opus`, an Anthropic model ID, or a provider-format ID for Amazon Bedrock, Google Cloud's Agent Platform, Microsoft Foundry or an LLM gateway.

```json
{
  "modelPicker": {
    "options": [
      { "model": "opus", "label": "Big refactors" },
      { "model": "us.anthropic.claude-sonnet-4-6", "label": "Sonnet (production)" }
    ]
  }
}
```

A `label` changes only what the picker shows, not which model Claude Code runs. Kenji places the key in managed or user settings, since project and local settings ignore it.